Adding one optional input to a laundromat chain's price-change function removed its approval step, with no error anywhere. The function is a custom tool in Claude Managed Agents, run by the chain's backend, and the update resent the tool without its `permission_policy`.

An update replaces `tools`. A custom tool sent without its policy silently returns to the default, `always_allow`, so include the policy every time:

```json
{
  "tools": [
    {
      "type": "custom",
      "name": "set_price",
      "description": "Change the price of a wash cycle.",
      "input_schema": {
        "type": "object",
        "properties": {
          "cycle": { "type": "string" },
          "price": { "type": "string" },
          "note": { "type": "string" }
        },
        "required": ["cycle", "price"]
      },
      "permission_policy": { "type": "always_ask" }
    }
  ]
}
```

To decide whether the agent needs an update at all, compare only the fields that you set. A read can hold fields and defaults that you never sent, so a full comparison can report differences that you didn't cause.